**Q: I'm trying to allow a claude.ai connector in Claude Code and added a `serverName` entry for it, as I do for other MCP servers. Claude Code shows a message mentioning `serverUrl`. What does it want?**

It wants the connector's address. The message is:

```
To allow a claude.ai connector, enter its address as serverUrl
```

This comes from the way Claude Code matches `serverName` entries. For a claude.ai connector, the way to allow it is by address, so enter that address as `serverUrl` in place of the `serverName` entry that you wrote.